**Q: Surely one of the two AWS routes has Claude Mythos 5.2 for the SDK computer toolset? All our infrastructure is on AWS.**

Neither does. For the beta browser and computer use SDK toolsets, which let Claude operate a browser or desktop from Anthropic's Python or TypeScript SDK through the Messages API, Claude Mythos 5.2 is absent from both Amazon Bedrock and Claude Platform on AWS. If an earlier Mythos version works for you, Amazon Bedrock lists Claude Mythos 5.1 and Claude Mythos 5, and it's the only AWS route with any Mythos model for these toolsets. Claude Platform on AWS lists none. Using Claude Mythos 5.2 means the Claude API, either Claude Models on Google Cloud offering or Microsoft Foundry (hosted on Anthropic).